**Which Developer API key is generating this traffic?**

An organization that suspects one of its Claude Developer API keys has been exposed needs usage broken out key by key. Traces are a weak basis for that check, since whoever holds the key can turn off the sampled flag in the `traceparent` header and send requests that leave no OpenTelemetry spans. Requests without spans are still counted by the Usage and Cost Analytics API, typically within 4 hours. Query it and group the results by `api_key_id` to follow what each key has used.